**I assumed `cmek` and `storage` were two names for one thing, encrypted storage. Why does Enterprise Frontier Safeguards list both?**

They cover different resources. Both appear in `programs.efs.features` on a Claude Platform user profile, the field that says what a customer's Enterprise Frontier Safeguards (EFS) approval covers, but `cmek` concerns a key and `storage` concerns a bucket:

- `cmek` lets the customer's traffic use an encryption key held by you or by the customer.
- `storage` lets the customer's traffic use a bucket held by you or by the customer.

What they share is the ownership rule: either your platform or your customer can be the holder. Each has its own `status` of `active` or `inactive`, which you read by retrieving the profile with `GET /v1/user_profiles/{id}`.